**Q: Smallest prompt Claude Opus 5.6 will cache? And is there a flag to set?**

The minimum cacheable prompt, the shortest prompt that prompt caching accepts, is 512 tokens on Claude Opus 5.6. There is no flag for the lower threshold: shorter prompts can be cached with no code change.

If you remember 1,024 tokens, that's the minimum on Claude Sonnet 5. A 600-token prompt, for instance, falls below the Claude Sonnet 5 minimum but clears the one on Claude Opus 5.6. The 512-token figure is also a drop for code that migrates from Claude Opus 4.8, 4.7, 4.6, 4.5 or 4.1.